`AnthropicAWS` is the Python SDK's client for Claude Platform on AWS, and it is in beta. It handles SigV4 (AWS Signature Version 4) signing, builds the base URL from the region, and sends the `anthropic-workspace-id` header that identifies the target workspace. Its counterparts are:

- TypeScript: `AnthropicAws`
- C#: `AnthropicAwsClient`
- Go: `anthropicaws.NewClient()`
- Java: `AwsBackend`
- PHP: `Anthropic\Aws\Client`
- Ruby: `Anthropic::AWSClient`
- Rust: `aws::Client`